**Briefing: evidence of return from Claude Code on Google Cloud**

**Framework.** Anthropic's October 27, 2026 article on Claude Code costs and ROI describes three levers. Usage and costs are governed and apportioned under *control*, visualized under *track*, and mapped to return on investment under *prove*. Anthropic groups what platform engineers care most about measuring into usage, developer satisfaction and impact.

**What the product can report.** Through its OpenTelemetry metrics, Claude Code lets an organization track or derive six contribution and productivity figures:

- code suggestion accept rate
- lines of code modified
- commits created
- pull requests (PRs) created
- cost per unit of output
- PRs per user

**Limit to keep in mind.** The PR figure reflects what Claude Code creates. It does not show what is eventually merged. Source control and ticketing systems remain the record of what shipped, and Anthropic advises correlating the telemetry with GitHub or GitLab and with the ticket tracker.

**Customer results reported in the article.**

At Delivery Hero, a team overhauled a design system across 100 UI components. Anthropic reported that Claude Code did in minutes what would normally take a week of an engineer's time.

At Shopify, engineers were building faster with Claude Code, and non-engineers were building internal tools in minutes instead of days. Anthropic described this as expanding who can build at the company, in addition to speeding up existing builders.

At Fifth Dimension, engineers universally used Claude Code on Google Cloud. Their combined output, as reported in the article, was over 300,000 lines of code a month, with a 98% acceptance rate.